An IT manager is asked by his director how an AI tool could work inside the company's Kiteworks environment, what it would be able to touch, and what is claimed about its safety. He needs a short, accurate answer before the next meeting.

The Kiteworks MCP Server covers this case. It lets Large Language Model (LLM) applications interact with a Kiteworks instance, and the channel it uses is the Model Context Protocol (MCP). For scope, its listing in the Claude marketplace names three things an AI assistant can manage within the Kiteworks environment: files, folders and user information. On safety, the listing says this happens "while maintaining enterprise-grade security." The manager can report that phrase as the listing's own claim about the server.